Sana maintains her company's code review plugin and is testing a change. She starts Claude Code with `--plugin-dir` pointing at her edited copy, yet none of her edits show up.

Typing `/plugin` and opening the **Errors** tab reveals why:

```text
--plugin-dir copy of "<name>" ignored: plugin is locked by managed settings
```

`--plugin-dir` is a flag that loads a plugin from a path she supplies. Her organization's managed settings, which an administrator deploys, enable or disable this plugin by name. In that case Claude Code ignores the `--plugin-dir` copy of it, so that the flag can't override the policy. This holds in both directions: a plugin that managed settings enable is locked just as one they disable is. Since the lock comes from managed settings, Sana raises it with her administrator.